A librarian running a digital literacy workshop filters her browser's stored data by claude.ai to show participants the advertising entries. She wonders whether that one domain tells the whole story.

It does not, because some of the targeted marketing cookies that Anthropic lists for its websites sit on other companies' domains. Twitter's and Microsoft's third-party cookies show this:

- Twitter, on twitter.com: `guest_id`, `guest_id_ads`, `guest_id_marketing` and `personalization_id`, 348 days each
- Twitter, on t.co: `muc` and `muc_ads`, 400 days each
- Microsoft, on claude.ai and claude.com: `_uetsid` (1 day), `_uetvid` (390 days) and `_uetmsclkid` (90 days)
- Microsoft, on bing.com: `MUID`, 390 days

To look for these, she should check twitter.com, t.co, bing.com and claude.com as well. All are marketing cookies, which are not necessary to deliver Anthropic's Services, and enabling global privacy controls in the browser is one way to control how personal data is shared or used.